`stage_promotion` and `stage_price_update` are two staging tools of the merchant agent in Anthropic's anthropics/commerce-agents repository, and the pricing-promotions skill lets scope choose between them. `stage_promotion` handles a move limited to particular dates or nights, a price lift included. `stage_price_update` moves the base price from now on. If the operator directs a move but has no dates yet, Claude is told to stage it right away as a price update, put the assumption in its note, and offer to convert it into a date-bound promotion once the dates are in hand.